**If I edit a member's auto-raised limit and later put the raised number back, it still drops automatically afterwards, right?**

It won't. On a Claude Enterprise member's per-user spend limit, an automatic raise (the read-only `auto_raise` field in the Claude API's beta `GET /v1/organizations/spend_limits` response) normally ends with Anthropic reverting the limit some time after the raise's `expires_at`. Setting a different amount before that revert, through the API or in claude.ai, ends the raise for good. `auto_raise` turns `null` and no revert happens, even when a later write restores the raised amount.

Writing the same amount is different: the raise stays in place and the limit still reverts. An automatic approval in a later period can also start a new raise on that limit.